**Q: Once a doc passes the fresh-Claude test in the doc-coauthoring skill, I can treat it as verified and skip reading it again, can't I?**

The skill advises otherwise. In its Final Review, which follows a passed Reader Testing stage, Anthropic's doc-coauthoring skill (anthropics/skills repository) tells Claude to recommend that you do a final read-through yourself, because you own the document and are responsible for its quality. Claude also suggests double-checking any facts, links or technical details, and asks you to verify that the document achieves the impact you wanted. After that it asks whether you want one more review or whether the work is done.